The tumblr-accessibility-review skill is one of the 14 Agent Skills in "Tumblr Posts Skills - Automations.app", a plugin listed in the Claude marketplace. According to the plugin's listing, this skill reviews Tumblr text and media. The review looks at five things: accessible structure, alt text, transcripts, contextual tags and any mature-content labels that apply.